**Finding the stale wording in years of accumulated instructions**

Six contributors have edited the prompts of a meal-kit company's ordering assistant, and nobody knows which lines still earn their tokens. The current plan is for someone to reread everything and cut by instinct.

The `/claude-api` skill has a subcommand for the job: `prompt-audit`. It examines the prompt surface, meaning prompts, skills and tool descriptions, against pattern tables of dated prompt text. Its output is a report plus a proposed diff.

Within the wider `/claude-api cost-optimize` workflow, which also covers caching, loop structure, output, batching, effort and model choice, the audit is one of the input-token levers, and its report and diff fold into that workflow's deliverables. It matters because prompts written for an older Claude model make a newer one over-work. Skip it when the prompt surface is small and was audited recently.